**Archived, failed or done advising: one event covers all three**

Three situations in a Claude Managed Agents multiagent session lead to the same outcome. A thread gets archived, a thread runs into an error it cannot recover from, or an advisor's consultation comes to an end. After any of these the thread is terminated and stops accepting input, which differs from an idle thread whose agent is awaiting input. The session-level stream, called the primary thread, reports the outcome as `session.thread_status_terminated`. Archiving and unrecoverable errors are examples of causes rather than a complete list. Managed Agents is a beta feature.